`plugin_id` is the path parameter of the Get Plugin endpoint in the Claude Plugins API, `GET /v1/organizations/plugins/{plugin_id}`. It is a string holding the ID of the Plugin to retrieve, and Plugin IDs carry the prefix `plugin_`, for example `plugin_01JyHfbRkZvD1gW7oTqXc3Ne`. The Plugins API serves Claude Enterprise organizations only, excluding those with HIPAA readiness enabled, and Claude Platform (Claude Console) organizations do not have it.